**A user signed in with Claude last month and again yesterday, both times with `offline_access`. I revoked the refresh token from last month, yet the app still refreshes fine. Shouldn't any of their tokens cut the link?**

Only the current ones do. A sign-in that includes `offline_access` creates a sign-in connection between the person and your app. A token issued before the person's latest `offline_access` sign-in doesn't end that connection, which is why last month's token left it in place.

Put one of these in the `token` parameter of the revocation request:

- the connection's newest refresh token
- the access token that came with that refresh token

Either one ends the connection along with all of its access and refresh tokens. Each refresh replaces the refresh token, so keep your stored copy current. Signing in with Claude is a Beta Service, so this behavior can change.